**What wins if an extra parameter has the same name as a documented one?**

*Ruby SDK. Custom header, query param and body field needed on `messages.create`. And which value applies on a name clash?*

Put all three under `request_options:`, using `extra_query`, `extra_body` and `extra_headers`. The Anthropic Ruby SDK accepts these for any endpoint:

```ruby
anthropic = Anthropic::Client.new
value = "example"
message = anthropic.messages.create(
  max_tokens: 1024,
  messages: [{role: "user", content: "Hello, Claude"}],
  model: :"claude-opus-5-6",
  request_options: {
    extra_query: {my_query_parameter: value},
    extra_body: {my_body_parameter: value},
    extra_headers: {"my-header": value}
  }
)
```

On a clash, the `extra_` value wins: it overrides the documented parameter of the same name. That override is why these options should, for security reasons, be used only with trusted input data.